A typo fix, or so it seems, arrives for review in the repository of a locksmith-dispatch app. It changes the address from which Terraform downloads the Claude plugin to a nearly identical name under another publisher.

That change should be rejected. The only official Anthropic Terraform provider is `anthropics/anthropic`, with an "s" in the first part:

```hcl
terraform {
  required_providers {
    anthropic = {
      source = "anthropics/anthropic"
    }
  }
}
```

The address matters because a provider runs with the user's credentials. A look-alike provider would run with the credentials of the developer or pipeline that executes Terraform. The reviewer checks the `source` line in the root and in every module, since each module that uses the provider repeats the entry. The official provider is in beta, and its code lives in the `anthropics/terraform-provider-anthropic` repository on GitHub.